Finding out who is speaking in an embedded Zoom meeting means reading `payload.userId` from the 'active-speaker' event. Arrivals are signalled by 'user-added', departures by 'user-removed', and SDK failures by 'error'. The Embed Meetings guide in the Zoom plugin subscribes to each of these Zoom Meeting SDK events the same way, by passing the event name and a handler to `client.on()`.

```javascript
client.on('active-speaker', (payload) => {
  console.log('Active speaker:', payload.userId);
});

client.on('error', (payload) => {
  console.error('SDK Error:', payload);
});
```